A cloud architect at a university, Tomás, has to tell his change board which pieces of Google Cloud will be touched before a colleague deploys Claude Gateway with Terraform.

The Claude Gateway Terraform (Cloud Run) example, in `examples/gateway/gcp/terraform/` of the anthropics/claude-code repository, covers the same scope as `../setup.sh`, namely sections 1–7 of the GCP walkthrough. In order, it handles:

1. APIs
2. A service account and IAM
3. An Artifact Registry repo
4. A VPC with Private Services Access
5. Private-IP Cloud SQL running PostgreSQL 16
6. Secrets
7. Cloud Run with Direct VPC egress

Tomás can hand the board this sequence, running from APIs through to the Cloud Run service. He also notes that the files are offered as a working example to adapt, not as a supported production deployment.